**What Claude Code says when a gateway spend limit is reached**

The cap, its reset time and the operator's message all appear in the limit-reached message that a Claude Code user sees on hitting a gateway's spend limit. For this to work, the gateway has to be on 2.1.225. The Claude Code release with the same number, 2.1.225, introduced the behavior by adding gateway spend-limit support to the usage warning.